**I want one Claude Code hook for TypeScript files whether Claude edits or writes them. I assumed I could put both tools in one `if` value with a pipe, the way I do in matchers. Right?**

No, pipe alternation is supported at the `matcher` level, the field that filters tool events by tool name. The `if` field, which filters a handler by tool name and arguments, needs a separate handler for each tool, each with its own value. Here the script path is a placeholder for your own:

```json
{
  "hooks": {
    "PostToolUse": [
      {
        "matcher": "Edit|Write",
        "hooks": [
          { "type": "command", "if": "Edit(*.ts)", "command": "\"$CLAUDE_PROJECT_DIR\"/.claude/hooks/check-ts.sh" },
          { "type": "command", "if": "Write(*.ts)", "command": "\"$CLAUDE_PROJECT_DIR\"/.claude/hooks/check-ts.sh" }
        ]
      }
    ]
  }
}
```

When only the tool names matter, `"matcher": "Edit|Write"` without `if` covers both tools.